**Will Claude Code on the web warn me before I lose files?**

*Q: I started a cloud session with no repository and built up some files in it. If I archive or delete it, I'll always be warned first, right?*

A: Don't count on "always". In the Claude Code 2.1.359 release (January 5, 2027), Claude Code on the web added a warning before you archive or delete a cloud session with files that aren't on GitHub, but only for some sessions started without a repository on individual plans. The release also added a notice in some cloud sessions when their unpushed work or files could soon be lost, and that notice says how to keep them. Both reach only some sessions, so check for unsaved files yourself before archiving or deleting.